# Troubleshooting: List Service Account Workspace Members fails or looks incomplete

This entry covers the Claude API's beta organization endpoint `GET /v1/organizations/workspaces/{workspace_id}/service_accounts`, which lists the service accounts that are members of a workspace.

**The request is refused when sent with an Admin API key.**
Admin API keys do not work on this endpoint. Replace the key with an OAuth access token that has the `org:admin` scope and send it as the bearer token.

**The response is a 400 error.**
Check whether the workspace has been archived, since archived workspaces return 400 from this endpoint. Their memberships can still be audited from the other direction: call `GET /service_accounts/{id}/workspaces` for the service account in question.

**A service account's default-workspace membership is absent.**
That is expected behavior. The implicit membership in the default workspace is not part of this list, so a missing entry does not show that the membership is gone.

**A service account that used to appear is no longer listed.**
One possible cause is that the service account itself was archived. Memberships of archived service accounts are dropped from the results.

The two archive cases are easy to confuse. Archiving the *workspace* makes the whole call fail with 400. Archiving a *service account* leaves the call working and removes only that account's membership from the `data` array.